Mei tries to reproduce Claude's published DeepSearchQA score with her own harness. The run completes without a single exception, yet the final number is well below what she expected, and she starts to suspect her prompts.

Silent server-tool throttling in the Claude Messages API is a possible cause worth checking first. Server tools have rate limits separate from model token limits, and exhausting them produces a tool-result error inside a successful response, with no API error raised. The sign to look for is code-execution cells that print `rate_limit_error` or `too_many_requests`.

The Claude Cookbook's agentic search harness in Python keeps a per-turn summary in `result["transcript"]`, where `result` is the dictionary returned for one question:

```python
for line in result["transcript"]:
    print(line + "\n")
```

Should those strings turn up, Mei can lower concurrency or contact Anthropic support for higher tool rate limits.